**Bringing a tunnel host online: token first, containers second**

Once the certificates of a Claude Enterprise MCP tunnel are set up on a Docker Compose host, two actions remain before the stack runs, and both happen in the deployment directory. First, the tunnel's connect token has to be written to the file `data/connect-token`. With that file in place, the engineer launches the stack using a single command:

```bash
docker compose up -d
```